Some teams want to be billed through AWS Marketplace while typically getting same-day access to Claude features. The option that offers both is run by Anthropic and stands as an alternative to Claude on Amazon Bedrock. Its name is Claude Platform on AWS. Existing Bedrock users who decide to switch can follow the migration guide written for them.